**Q: When a timeout fires, our worker abandons the Claude response stream halfway. We're on message threads. Any cleanup needed before the next turn?**

Yes. With the SDK helper for message threads (beta on the Claude API), a stream that you stop reading early must be ended so that the thread is free for another turn. The method varies by language:

- **Python:** exit the `with` block.
- **TypeScript:** leave the loop, or call `abort()`.
- **Go:** call `Close`.
- **Java, Ruby, PHP:** call `close()`.
- **C#:** dispose of the enumerator, which happens when you leave `await foreach`.

Put that step in your timeout path. When there's no reason to stop, read to the end, since the helper records the response at `message_stop`.